**Do I need a separate admin login per workspace?** *We have eight workspaces in our Anthropic organization and I'm reviewing membership in all of them. My `org:admin` token is attached to just one, so I was about to log in eight times.*

One login is enough. On Admin API endpoints (`/v1/organizations/*`), an `org:admin` OAuth token is not confined to the workspace that it's bound to, so the same token can handle the review for all eight. For the same reason, the binding is not a way to narrow what an admin token can touch.

The binding matters in one place. The organization webhooks endpoints, `/v1/organizations/webhooks`, refuse a token bound to a workspace other than the Default Workspace. Use an Admin API key there, or a token bound to the Default Workspace or to none.